Collect first, then fetch: this order retrieves whatever Claude wrote during code execution, and it applies equally to files made by an Agent Skill. A Go program walks the result blocks, both `BashCodeExecutionToolResultBlock` and `CodeExecutionToolResultBlock`, and notes the `FileID` of every entry in `b.Content.Content`. Each id then gets one call to the Anthropic Go SDK's `client.Files.Download`:

```go
for _, output := range b.Content.Content { // per result block
    fileIDs = append(fileIDs, output.FileID)
}
```

```go
file, err := client.Files.Download(ctx, id, anthropic.FileDownloadParams{}) // per id
```